**`file:` and `env:` material in the self-hosted Agent Proxy**

`file:` and `env:` are two value sources for entries in the secrets file of Claude Code's self-hosted Agent Proxy, and they refresh differently. The proxy reads a `file:` value on every request, so edits apply without a restart. It reads an `env:` value only at start. On a VM, never place secret values in the systemd unit's `Environment=` lines. Use `file:` material, or an `EnvironmentFile=` owned by root with mode 600. Because systemd can change values with backslashes or quotes in that file, reserve `env:` for simple tokens.